Gleap is a plugin in the Claude marketplace, listed at claude.com/marketplace/plugins/gleap. It lets a user work a Gleap support queue from inside Claude. The plugin covers two jobs: triaging the support inbox and drafting grounded replies to tickets. A drafted reply does not go out on its own, because it is sent only after the user approves it.